**My impression is that Anthropic marketed the Android app purely as a business tool. Correct?**

That's mistaken. Anthropic pitched the Claude Android app for work or for fun when it announced it on July 16, 2024. Its example uses mixed the two: drafting a business proposal between meetings, translating menus while traveling, brainstorming gift ideas while shopping, and composing a speech while waiting for a flight. The business proposal is a work task, while the gift ideas and the menus are everyday personal uses, all framed as talking to Claude from anywhere.